`stream.controller.abort()` cancels a streaming response in the Anthropic TypeScript SDK. Here `stream` is the object obtained from a streaming Claude API request:

```typescript
const client = new Anthropic();

const stream = await client.messages.create({
  max_tokens: 1024,
  messages: [{ role: "user", content: "Hello, Claude" }],
  model: "claude-opus-5-6",
  stream: true
});

stream.controller.abort();
```

The SDK offers a second way to cancel as well: using `break` to exit the `for await` loop that reads the events.